One failed launch does not always cost you the link to a Claude Managed Agents session viewer. If the browser reports `ERR_FILE_NOT_FOUND` or "File not found", it likely could not access the system temporary directory where the latest `ant` version writes a file that redirects to the viewer, and the attempt isn't counted as opening the URL. The limits still hold: a single opening, no later than 2 minutes after printing. Reloads of the opened tab work, while opening it elsewhere requires rerunning `ant beta:sessions connect --web` (`ant` CLI version 1.32.0 or newer).